A 421 response during tunnel testing of a Claude Managed Agents MCP server matches the server's behavior for a `Host` header it has not been told about. Anyone exposing the server through ngrok or cloudflared needs to put the tunnel's hostname in `ALLOWED_HOSTS`. Locally the server is at `http://127.0.0.1:3000/mcp` after running:

```bash
bun run http
```

This host check is part of the Streamable HTTP transport in Anthropic's `mcp-server-typescript` quickstart from the claude-quickstarts repository.